**Which entry a member gets when two connectors share a name**

Imagine that a tenant in Claude for Government has an MCP (Model Context Protocol) server added as `tickets`, and an organization in that tenant adds its own `tickets`. Members of the organization get the organization's version alone, with nothing merged in from the tenant's: the server address, the authentication, the selected products, and the tool policy all come from the organization's entry. The rule behind this is that a connector name used at several levels resolves, per member, to the most specific level that applies.